A `marketplace_id` sent to `POST /v1/organizations/plugins` (Claude Enterprise Plugins API) must identify an organization-owned `manual` marketplace. Other values fail as follows:

- `400`: the marketplace is synchronized from Git, or it already holds 1,000 plugins. Upload to a different `manual` marketplace, or change the repository.
- `403`: the ID belongs to a member's personal marketplace.
- `404`: the ID is not one of your organization's marketplaces. Look it up with `GET /v1/organizations/plugin_marketplaces`.